# Questions from employees of Anthropic partner companies about Claude Academy

People at companies in Anthropic's partner program can be dealing with three sites: the old course site anthropic.skilljar.com, the partner training site anthropic-partners.skilljar.com, and Claude Academy at academy.claude.com.

**I have accounts on both Skilljar sites. Which one was moved to Claude Academy?**
Neither was, because no account moves over by itself. Anthropic also can't merge the two.

**What do I have to do, and by when?**
Import your anthropic.skilljar.com history into a Claude account that uses the same email as that Skilljar account. Do it before the site closes in early December.

**Will my partner account close too?**
No. The anthropic-partners.skilljar.com account isn't affected by the closure.

**I'm registered for a Claude certification exam. Will passing it give me an Academy badge?**
The exam and the badge are separate things. An Academy completion badge costs nothing and comes from passing a course's quizzes on academy.claude.com. The certification exams form a paid, proctored program in which Pearson delivers the exam and the credential is issued through Credly. Academy doesn't issue it.

**Can a friend at a non-partner company sit the exam?**
No. The Pearson/Credly program is open only to companies in Anthropic's partner program, through the partner training site. Your friend can still earn completion badges on Claude Academy with a free Claude account.

**Who handles my voucher or exam date?**
Vouchers, scheduling, exam access and credentials earned by exam all belong to the Pearson/Credly program and not to Claude Academy.